**Is a Claude Code session's Anthropic API traffic decrypted in your network?**

When a session's tokens also work without a proxy, as on a runner that registers directly, its connection to the Anthropic API can pass through undecrypted. Otherwise, model calls, claude.ai connector calls, and the transcript are decrypted on the way, and on some routes, including model calls, the session's token is redeemed for its Anthropic token (a token the API accepts directly). The component doing this for Claude Code is the self-hosted Agent Proxy.